**Q: Inline base64 image for Claude Messages API, Python SDK. Does `media_type` sit next to `"type": "image"`?**

No, it belongs one level down. The outer block has `"type": "image"` and a `source` object. Inside `source` you put three keys: `"type": "base64"`, the `media_type` that names the image format, and `data`, which is the base64-encoded string. For a PNG file whose encoded contents are in the variable `image_data`, the block is:

```python
{
    "type": "image",
    "source": {
        "type": "base64",
        "media_type": "image/png",
        "data": image_data
    }
}
```

Note the two different `type` keys: the outer one identifies the content block as an image, and the inner one says the image arrives as base64 data. Add the block to the `content` list of a user message passed to `client.messages.create()`.